**A detach is only complete when nothing names the bucket**

Freeing a Claude workspace from your own Amazon S3 bucket means leaving no storage setting that still points at it, and then allowing time, because detaching is no more immediate than attaching. With Enterprise Frontier Safeguards (EFS), which is in beta, the Admin API exposes two such settings inside the workspace's `inference_data_privacy` object: `safeguards_storage` and `transcripts_storage`. Give each one that references your bucket the type `internal`. You don't need separate calls for them.